The `secret_store` section configures where a self-hosted Claude Managed Agents server writes vault credential secrets, and its values should be chosen once. The server loses track of the secrets it wrote earlier if you remove the section, point `address` at another HashiCorp Vault, or change `type`, `prefix`, `region`, `project`, `vault_url`, `mount`, or `namespace`. The last two of those are optional HashiCorp Vault settings. Only restoring the old values lets the server find those secrets again.